**Planning key permissions for a tool that deletes content**

A tool meant to remove claude.ai chats, files, project documents, or projects for a Claude Enterprise organization needs its permission settled when its Compliance Access Key is created. Granting `read:compliance_user_data` lets the key retrieve content through the Compliance API and doesn't include the right to delete it, since that right is a separate grant. Every one of the four delete endpoints, each of which deletes permanently, requires the scope `delete:compliance_user_data`.